**Q: Where does Working Memory fit in the 4D framework?**

It connects to Description. In the 4D framework referenced by Claude Academy's AI Capabilities and Limitations course, Working Memory is what Description acts on. Working Memory is the course's name for the fact that an AI model has a fixed context window, a workspace it can attend to, and cannot attend to anything outside it. Knowing how that window works guides three decisions: how to structure context, when to front-load, and when to start fresh. Front-loading means putting important material at the start, for example placing a key instruction at the very top of a long document instead of in its middle.